A public library's book-recommendation chat has a winner from offline testing: a Claude configuration that scores as well as the current one for less money. The developer plans to switch everyone over on Monday and delete the test scripts.

Both steps are premature. Run the winner in shadow on a slice of traffic first, meaning alongside the live configuration, before cutover. Afterward, keep the evaluation suite running.

The reason is that the numbers move. Anthropic's published cost figures reflect list prices at the time of measurement and drift as models and prices change. The workload shifts them too, through its escalation rate, how cleanly its tasks split, and transcript length. If patrons start holding much longer conversations, the library's cost per task changes with them.